# Review: making signed commits work in a macOS Code session

**Context.** A developer uses Code sessions in Claude Desktop on Claude for Government, on macOS, where Claude's shell commands run in an operating-system-level sandbox. Commit signing fails because the key lives in an SSH agent. Git talks to that agent through a socket, and commands inside the sandbox cannot reach it.

**Proposed change.** Exempt `git commit` from the sandbox with `sandbox.excludedCommands` in the developer's Claude Code settings file.

**Reviewer comment 1.** This change is within your power to make. The sandbox limits Claude and does not bind a user who chooses to loosen it: you can exempt commands, and you can widen which files sandboxed commands read or change. An exempted command leaves the sandbox and runs under the permission mode you select for the session.

**Reviewer comment 2.** The exemption opens a path out of the sandbox. A sandboxed command can edit files that git executes during a commit, such as hook scripts kept in the working tree. The next exempted `git commit` then runs that edited code with no sandbox around it.

**Reviewer comment 3.** macOS has an alternative that keeps git inside the sandbox: list the agent's socket path under `sandbox.network.allowUnixSockets` in the same settings file. The same approach fits a hardware-backed key manager reached through a socket.

**Reviewer comment 4.** The alternative has its own cost. Access to the socket is not limited to git. Once the path is listed, every sandboxed command in your Code sessions can ask the agent to sign or authenticate.

**Outcome.** The developer dropped the exemption and listed the socket path, accepting the wider access to the agent.